A soap maker tried to save a new shop entry for her lavender bars, and the draft could not be created. She has no idea which detail is absent, and she does not want to answer a long questionnaire about things she has already provided.

The Create Listing for Etsy plugin in the Claude marketplace has a skill for this moment, called `missing-facts-check`. It checks which facts an Etsy listing still needs before it can be saved as a draft, and then it asks only for those. The soap maker is not asked again for facts the listing already has. The skill is used when a seller asks what is missing, what Etsy requires, or why a draft could not be created, so her question about the failed draft is one it is meant to answer.